Token usage that climbs far beyond what one conversation would consume is expected when a Claude API agent delegates to parallel subagents by default. Each substantive request may start many subagent conversations, and together they multiply what the session uses. That multiplication comes from the fan-out of an orchestration mode, the session switch that grants standing permission for such delegation. Turn the mode on when a task is worth the extra tokens, and leave it off for work that is not.